On a whiteboard, the architect of a car-parts search tool draws five routes to Claude that different teams have adopted. He wants to mark which ones the organization's approved-address list in the Claude Console actually guards.

Only the direct route gets a mark. IP allowlisting for a Claude Platform organization is a beta feature that checks requests to covered Claude API endpoints, such as Messages and Files. It doesn't apply to these four:

- Claude in Amazon Bedrock
- Claude Platform on AWS
- Claude Models on Google Cloud
- Claude in Microsoft Foundry

Claude Platform on AWS is the easy one to misjudge, since its name includes "Claude Platform", but it is excluded like the others. Adding or removing a range in the Console changes nothing for traffic on those four routes, so the architect shouldn't count the allowlist as protection for them.